**A tab list that passes locally but fails at the API**

A repeated tab ID, a tab count the API doesn't accept, or a report without one active tab can get past the SDK and still be rejected by the Claude API. Uniqueness and count go unchecked on the SDK side, and the active tab is checked only some of the time. Validate these in the code that builds the state report for the beta browser toolset: the `_browser_state` method in Python, or `browserState` in TypeScript.